Last month a dairy cooperative shut down its trial deployment without deleting it. Today two live deployments share one Kubernetes cluster, and an engineer collecting certificate fingerprints plans to check the cluster once and ignore the trial.

That would leave gaps. After a setup token is revoked on a Claude Enterprise MCP tunnel, the certificate authority (CA) fingerprint check covers every install of the tunnel. Stopped installs count, and installs that share a cluster or host are each checked.

How an install is addressed depends on how it was deployed:

- **Helm:** use the install's own name and cluster context.
- **Docker Compose:** use the install's own deployment directory.
- **An added host:** it uses the CA of its first host.

The cooperative's engineer therefore prints three fingerprints and gives them to an Owner, who compares them with **Certificates** on the tunnel's page.